**Q: I'm prototyping on my laptop with the Python Claude Agent SDK, and approving each file edit is wearing me out. I trust the edits, but I'd rather not wave through every shell command. Anything in between?**

Use the `"acceptEdits"` permission mode:

```python
options = ClaudeAgentOptions(permission_mode="acceptEdits")
```

It auto-approves file edits and common filesystem commands (`mkdir`, `touch`, `mv`, `cp`, etc.) inside your working directories. Other Bash commands follow the default rules, so the shell as a whole is not auto-approved.

This is the recommended mode for agents that edit files on a dev machine. It fits when you trust Claude's edits and want faster iteration, such as during prototyping or when working in an isolated directory. In TypeScript the same option is named `permissionMode`.